Tool use in Claude, as Anthropic described it for the Claude 3 models on May 30, 2024, divides the work between developer and model. The developer defines a toolset, meaning the set of tools Claude can draw on, and specifies a request in natural language. Claude picks the appropriate tool to fulfill the task and, when appropriate, executes the corresponding action.